**Reference: data sources and tools in Adspirer Marketing Analytics & Attribution**

The Claude marketplace listing for the Adspirer Marketing Analytics & Attribution plugin names nineteen tools. Eleven of them carry the name of a platform that the plugin reads, and eight stand apart from that per-platform set.

Eight tools correspond by name to advertising platforms:

| Advertising platform | Tool |
|---|---|
| Google Ads | `google_ads_analytics` |
| Microsoft Advertising (Bing Ads) | `bing_ads_analytics` |
| Meta Ads (Facebook and Instagram) | `meta_ads_analytics` |
| TikTok Ads | `tiktok_ads_analytics` |
| LinkedIn Ads | `linkedin_ads_analytics` |
| Amazon Ads | `amazon_ads_analytics` |
| Walmart Connect | `walmart_ads_analytics` |
| ChatGPT Ads | `chatgpt_ads_analytics` |

Three more correspond to the Google measurement products that the plugin reads alongside the ad platforms:

| Measurement product | Tool |
|---|---|
| Google Analytics (GA4) | `google_analytics` |
| Google Search Console | `google_search_console` |
| Google Tag Manager | `google_tag_manager` |

The naming differs between the two tables. Every ad-platform tool ends in `_ads_analytics`, and Microsoft's tool uses the Bing name. The measurement tools simply spell out the product name.

The remaining eight tools fall into two naming patterns. Five begin with `get_`: `get_campaign_performance`, `get_meta_campaign_performance`, `get_connections_status`, `get_usage_status` and `get_tool_schema`. The other three are named for an analysis: `audit_conversion_tracking`, `diagnose_funnel` and `competitor_ads_research`. Meta therefore appears in two tool names, once among the ad-platform tools and once among the campaign performance tools.